"batch_key or labels_key not found" is an scvi-tools issue that the troubleshooting guide in Anthropic's bio-research plugin traces to a column name mismatch in `adata.obs`. Its solution lists every available column and then flags those whose lowercase names contain "batch" or "sample" as potential batch columns.

```python
print(adata.obs.columns.tolist())

for col in adata.obs.columns:
    if 'batch' in col.lower() or 'sample' in col.lower():
        print(f"Potential batch column: {col}")
```